**Q: Output of data-consolidate in Claude for Manufacturing: what files?**

Two. The data-consolidate skill emits an XLSX dataset and an HTML data quality report.

The XLSX file is the working dataset, joined from the plant's scheduled exports and any connected systems, and it is what the plugin's data-dependent skills read from by default. The HTML file is the data quality report that accompanies it. Both are produced in the last step of the skill's quick-start sequence, after the join has been made, every mismatch has been classified and each fix has been proposed, with nothing applied unless the user says yes.